`not a CA`, `lacks a subject key identifier`, `omits CertSign`, `the CA's key must be RSA`, and `combined CA PEM` are examples of certificate authority (CA) errors during setup of Claude Code's self-hosted Agent Proxy. They share one fix. Follow the procedure for replacing the proxy's serving CA, with one difference: use only the two new `interception-ca` files.